**For a nightly script I don't care about intermediate turns. Does the Claude tool runner have a "just run it all" call?**

Most of the SDKs have one. Besides iterating turn by turn, the tool runner (beta) offers a one-shot variant whose name depends on the SDK: `runner.until_done()`, `runner.runUntilDone()` or `RunToCompletion()`. Check which spelling your language uses.

The runner calls the API, executes your tool functions, feeds the results back, and ends its loop when Claude stops calling tools. For an unattended job, bound the loop with `max_iterations`. Iterate instead when you want to step in on individual turns, since each iteration yields the assistant message before the tools run. Rust has no tool runner, so there you write a manual loop.